**Q: I'm writing an allowlist so our bedrock-runtime gateway only injects system messages mid-thread for models that can take them. What goes on it?**

Twelve models go on it. Amazon Bedrock (bedrock-runtime) supports mid-conversation system messages, meaning `role: "system"` entries placed inside the Messages API `messages` array, on these:

- **Fable:** Claude Fable 5.2, Claude Fable 5.1, Claude Fable 5
- **Mythos:** Claude Mythos 5.2, Claude Mythos 5.1
- **Opus:** Claude Opus 5.6, Claude Opus 5.5, Claude Opus 5, Claude Opus 4.8
- **Sonnet:** Claude Sonnet 5.6, Claude Sonnet 5.5
- **Haiku:** Claude Haiku 5.5

Have the gateway check the operation too, since all twelve support the feature through InvokeModel and none through Converse. For a model outside the list, such as Claude Mythos 5, use the top-level `system` field or migrate to a supported model.